Getting your own Claude plugin into your organization's library, on a Team or Enterprise plan, takes a few clicks and sometimes one decision. The decision arises only in organizations that review submissions. There you propose one of three offerings, which are Available to install, Installed by default and Required, you may write optional release notes for the reviewer, and then you submit. The starting point in every case is Customize > Plugins, where you open the plugin and click "Publish to org."